Design review is on Thursday, and a developer at a cycling apparel brand must justify the architecture of the store assistant she forked. She can run the code, yet she cannot explain the reasoning behind its shape.

Her fork came from Claude for commerce, the open-source reference blueprint for shopping and merchant agents on Claude. Its rationale is laid out in an engineering post, "A guide to the anatomy of effective commerce agents," at https://claude.com/blog/the-anatomy-of-effective-commerce-agents. The post explains how the agents are built and why, including these six ideas:

- a single agent equipped with skills
- UI components exposed as tools
- safety enforced by the harness
- prompt caching
- memory
- evals

She can structure her review around that list and draw the arguments from the post. The GitHub repository remains the place for code, setup instructions, and safety documentation.